Claude Haiku 5.5, Claude Sonnet 5.5 and Claude Opus 5.5 were each trained on data up until June 2026. All three therefore have the same knowledge cutoff, the date to which a model's training data extends. Any of them may be unaware of events or information from after June 2026, and a user who asks about more recent events may not receive accurate information.